Haiku 4.5 accepts no effort parameter on the Claude API, while Opus and Sonnet do, and effort defaults differ by model. Code that sweeps across these models therefore sets effort explicitly where it is supported and leaves it empty where it is not. The Python tuples below hold a label, a model constant and an effort value: "high", "medium" or "low" for Opus and Sonnet, `None` for Haiku. They are the rungs of the model-and-effort ladder in the Claude Cookbook cost optimization guide, published August 9, 2026.

```python
[
    ("opus · effort=high", OPUS, "high"),
    ("opus · effort=medium", OPUS, "medium"),
    ("opus · effort=low", OPUS, "low"),
    ("sonnet · effort=high", SONNET, "high"),
    ("sonnet · effort=medium", SONNET, "medium"),
    ("sonnet · effort=low", SONNET, "low"),
    ("haiku", HAIKU, None),
]
```